Claude Science workshops are sessions for fellow researchers, led by PhD students and postdoctoral researchers who use AI to advance research and who apply through Anthropic's Claude campus program. Those selected lead a campus community of AI-native PhD scientists and postdocs and organize Claude for Science workshops. They also join speaker events with Anthropic's math and science teams and engage with Anthropic scientists on workshops and research.